**Q: Why would the same product show one price to shoppers and another in the merchant portal in Anthropic's commerce-agents repo?**

A: The two views compute a family's price differently. A family is a product with options, such as sizes, and each size is a variant. According to `docs/backends.md`, the storefront shows a "from" price, the lowest price among in-stock variants, and the family counts as in stock while any variant is.

The merchant portal shows the lowest variant price whether or not that variant is in stock, so the catalog does not appear to move when a size sells out. Portal stock is the sum across variants, and the portal reads the per-variant price range from the pricing context. If the cheapest sizes sell out, the storefront price rises while the portal price stays put.